**Self-test: four lookups in the Claude Platform documentation**

Name the page on platform.claude.com that answers each request, then check the answer.

**1.** A manager asks, "Did any Claude API default change recently, and when?"

*Answer:* the Release Notes, `https://platform.claude.com/docs/en/release-notes/overview.md`. Each entry carries a date, and entries record additions or changes to models, features, parameters and defaults.

**2.** An architect has heard a feature's name and needs to know its purpose and where it can be used.

*Answer:* the Features Overview, `https://platform.claude.com/docs/en/build-with-claude/overview.md`. It lists Claude Platform's features along with what each is for and where it is available. The difference from question 1 is that this page describes the set of features, while the Release Notes record dated changes.

**3.** Users say that a chat feature built on the Claude API feels slow, and nobody has numbers yet.

*Answer:* Reduce Latency, `https://platform.claude.com/docs/en/test-and-evaluate/strengthen-guardrails/reduce-latency.md`. It serves both needs, since it explains how to measure latency and lists ways to bring it down.

**4.** A developer wants the availability stages of Claude Mythos 5.

*Answer:* "Introducing Claude Fable 5", `https://platform.claude.com/docs/en/about-claude/models/introducing-claude-fable-5.md`. The title names only one model, but the page documents Claude Fable 5 and Claude Mythos 5 together, including their capabilities and API changes as well as availability stages.